**Why Claude in Chrome still asks on an always-allowed site**

You may see an approval request from Claude in Chrome on a website where you already selected "Always allow actions on this site." That ongoing grant lets Claude take multiple actions without asking each time, but it doesn't cover granting authorizations, downloading a file, or entering potentially sensitive information into a page. Each of these still needs your explicit approval first. In Claude in Chrome, which runs on Pro, Max, Ultra, Team, and Enterprise plans, these three are known as protected actions.